Latency levers are changes, such as caching or streaming, that may shorten the wait in a Claude application, and their availability differs by platform. Control over them varies too. When a project runs on a framework such as the Agent SDK or Managed Agents, the framework sets many of the levers itself. The developer's own code then controls only some of them, so a latency review should state which ones those are.